# The Design of the Bubble AI Agent

Bubble is a no-code platform on which people create apps in a visual development language, working with point-and-click tools in place of source code. Its Claude-powered assistant, the Bubble AI Agent, builds in that same language. Users can therefore move between AI chat and visual editing as they launch and scale an application.

The agent answers a limit of one-pass generation. Bubble already had a Claude-powered app generator that turned prompts into complete apps, but the Claude case study on Bubble explains that users needed to iterate on the result before a prototype became a real product. The agent helps them refine and extend an app without leaving the editor.

To the user, the agent is a chat window in the editor that accepts questions about how Bubble works as well as requests to add features. Behind that window, Claude receives three things besides the typed message:

1. Context about the user's app, namely its elements, data schemas and logic, which Bubble adds to each message on the backend.
2. Extensive instructions about Bubble's visual development language.
3. A set of Bubble-specific tools for modifying apps.

Changes follow a fixed order: the agent proposes them, the user approves them, and the edits are applied. The agent's reach across the editor is broad. It covers the full range of Bubble components and workflows and the built-in issue checker, which the case study describes as similar in spirit to a type-checker on source code. With that access the agent can generate complete user interfaces, data schemas and executable logic, and all of it can be edited visually afterward.